`anthropic.BetaToolRunnerParams` configures the Go SDK's beta tool runner for the Claude API. It contains the request settings in `BetaMessageNewParams` and bounds the loop with `MaxIterations`. Pass it to `client.Beta.Messages.NewToolRunner` after the slice of tools, here a previously defined `getWeather`. The runner is stepped with `NextMessage(ctx)` in a `for` loop, and a `nil` message signals that the conversation is complete.

```go
runner := client.Beta.Messages.NewToolRunner(
	[]anthropic.BetaTool{getWeather},
	anthropic.BetaToolRunnerParams{
		BetaMessageNewParams: anthropic.BetaMessageNewParams{
			Model:     anthropic.ModelClaudeOpus5_6,
			MaxTokens: 1024,
			Messages: []anthropic.BetaMessageParam{
				anthropic.NewBetaUserMessage(anthropic.NewBetaTextBlock(
					"What's the weather in Nairobi?",
				)),
			},
		},
		MaxIterations: 10,
	},
)

for {
	message, err := runner.NextMessage(ctx)
	if err != nil {
		log.Fatal(err)
	}
	if message == nil {
		break
	}
}
```